Some workflow tasks call for a single action run once, while others call for an automation assembled from triggers and actions. One plugin in the Claude marketplace claims to cover either need: its listing says users can run one-off actions or build automations. That plugin is Zapier, whose headline description places both options right after its claim about automating workflows across apps.